**A Pairing Session on the `anthropic` 1.x Upgrade (Python)**

Dana had opened a branch to take a batch job from `anthropic` 0.x to 1.x and was about to type a version number into `pyproject.toml`.

"Did you confirm that release exists?" Rui asked.

She had not. He suggested `pip index versions anthropic`, and added that `curl -s https://pypi.org/pypi/anthropic/json` gives the same answer through its `releases` keys. A requirement written from memory could name something that nobody can install, he said, so the list comes first and the pin second.

Dana picked the newest 1.x from the list and installed it. "Now I suppose I rewrite all the client code."

"No. This major version is a small step on purpose. The SDK's methods were not restructured relative to the last 0.x release, and you don't have to learn a new pattern."

"Then how do I know what to touch?"

Rui told her to search the code for affected call sites, then run `pyright` or `mypy` and compare the output with her list. Nearly all the required edits are mechanical, and a type checker catches almost all of them, provided 1.x is the version installed when it runs.

"Almost all," Dana repeated. "What else should I look at by hand?"

He pointed at the tests. The SDK's HTTP layer had moved from `httpx` to `httpx2`, its maintained fork, and her test suite mocked requests by patching `httpx`. Mocks of that kind stop seeing the SDK's traffic on 1.x without any warning, so she added them to her list.